One credential header per request is the rule for direct HTTP calls to the Claude API. If a request already puts its Developer API key after `Bearer` in `Authorization`, it shouldn't repeat the key elsewhere. Existing code may use an older alternative, which is accepted in place of `Authorization` as long as the two aren't sent together. That legacy header is `x-api-key`.